`JOB_FAILED` means that an asynchronous job failed, according to the Canva Connect API reference in the canva-creator skill of Anthropic's small-business plugin. Autofills, asset uploads and exports all run as jobs that Claude polls by job ID until `status == "success"`. When this code appears, the reference tells Claude to check `job.error.message`, and it names an oversized asset as a common cause.